Could a smaller model given more effort undercut a smarter one? The maker of a stargazing app faces that question after a Claude model tier failed the app's eval at low effort and then passed at medium.

The model × effort cost walk on the Claude API has a move for it, the overlap probe. After tier k fails and then passes, the passing cell becomes the incumbent with cost c*. Cells of tier k-1, the next tier down, may still be run if they are projected to cost less than c*. The comparison is the smaller model working hard against the smarter model barely trying, and it is the only place where the walk branches. The developer projects each candidate from its tier's token prices and a token profile measured at matching effort, and defers any that land above c*.